**Checklist request: what else has to go when an async tools fix says to take the wait tool out of `tools`, and what does it cost?**

After converting the async calls to ordinary ones, delete the wait tool's entry plus each `tool_addition` or `tool_removal` block that refers to it. Earlier wait calls and their results can remain in `messages`.

The cost shows up in prompt caching. Dropping the wait tool invalidates the cache from the very start of the Messages API request, whereas the other conversion edits invalidate it only from the first message you changed. Where responses contain thinking blocks, either kind of edit can also fail the prefix check. Remove the tool only when the fix calls for it.